**Q: When I register a webhook under the MCP Events Extension, who decides how long the subscription lives, my client or the server?**

Both take part, but the server has the last word. SEP-3415, the Events Extension proposal for the Model Context Protocol (created 2026-10-05, status Final), gives every webhook subscription a lifetime that is negotiated at subscribe time. Your client suggests a time to live with `ttlMs` in the `events/subscribe` request, which is the call that registers a callback URL for event POSTs. The server answers with `refreshBefore`, and that value is the authoritative grant: an ISO 8601 expiry timestamp, or `null` for no expiry. Unless you were granted no expiry, call `events/subscribe` again with the same subscription key before `refreshBefore` to keep the subscription alive.